The Emeritus list of the Model Context Protocol (MCP) project names four people, kept apart from the current Lead Maintainers and Core Maintainers. Justin Spahr-Summers, co-inventor of MCP, is Lead Maintainer Emeritus. Basil Hosmer, Che Liu and Nick Aldridge each hold the title Core Maintainer Emeritus. In MCP, Lead Maintainers are the final decision makers and Core Maintainers drive overall project direction.